**Never wrote approval logic for built-in tools in my Claude Managed Agents app and never needed it. Anything to add before pointing it at Amazon Bedrock?**

Add handling for calls that wait. On the Claude API, calls from the agent toolset (the agent's built-in tools) don't wait for approval by default, so clients written for it may have no such code.

Claude Managed Agents on Amazon Bedrock (beta) uses other defaults. With no policy set, the agent toolset gets `auto`, under which a call can wait, or `always_ask` where `auto` isn't available, under which every call waits. A waiting call holds the session with no time limit, so your client must respond to each confirmation request, one request per confirmation, or interrupt the session.